**Empty search results on every call, both web tools on. Is `web_search` broken in Claude Managed Agents?**

Look at the environment before you blame the tool. Enabling `web_search` and `web_fetch` on the agent is only one of two settings involved; the environment's networking mode is the other. An environment created like this in the Python SDK lists no hosts:

```python
environment = client.beta.environments.create(
    name="my-dev-env",
    config={
        "type": "cloud",
        "networking": {"type": "limited", "allow_package_managers": True, "allow_mcp_servers": True},
    },
)
```

Under `limited` networking the two tools reach only the hosts in `allowed_hosts`, and with none listed they return no page and no search result. Add the sites your job reads to `allowed_hosts`. Doing so also opens those hosts to the sandbox.